**`CLAUDE_CODE_SHELL`**

`CLAUDE_CODE_SHELL` sets the shell that Claude Code uses to run Bash tool commands. It accepts a path to a `bash` or `zsh` binary; other shells such as `fish` are not supported.

```bash
export CLAUDE_CODE_SHELL="/opt/homebrew/bin/bash"
claude
```

A value that isn't a working `bash` or `zsh` path is ignored, and Claude Code falls back to auto-detection. Auto-detection uses `$SHELL` when it points to `bash` or `zsh`. Otherwise it picks the first working `zsh`, then `bash`, found on your `PATH` and in standard install locations.